A car rental company's deployment pipeline ends with a step that puts a Claude plugin back on the default of the collection it lives in. The step succeeded on Monday. On Tuesday the same step, on the same plugin ID, failed with `404`, and the engineer suspected that someone had deleted the plugin.

The step calls the Plugins API, available to Claude Enterprise organizations, with an Enterprise Admin API key holding `write:plugins`:

```
DELETE /v1/organizations/plugins/{plugin_id}/installation_settings/organization
```

This endpoint returns `404` when the target holds no installation setting of its own. Monday's call removed the organization-wide setting, so the plugin already inherits its marketplace's default and Tuesday's call found nothing to remove. A group's `rbac_group_` ID that holds no setting gets the same `404`. The pipeline can check `organization_installation_preference_inherited` on the plugin first and skip the removal when it is `true`.